The chief of staff at a logistics firm has a question for IT. Office staff work in one Claude organization and the developers build in another. Is there anything that stands for the company as a whole, and does it have a place to be administered?

That entity is the parent organization. It represents a company across its Claude Enterprise and Claude Platform organizations. Claude's centralized management, which Anthropic announced in beta on November 5, 2026, gives the parent organization its own admin console at admin.claude.com.

In that console, the firm manages single sign-on, directory sync (SCIM), domain verification and groups once, instead of in each organization. Anthropic noted at launch that not every parent organization or organization was eligible yet, so the firm should read the setup guide before starting.